Every conversation in an online store's support agent opens the same way. Claude asks for the customer's account record, then asks for recent orders, and only then begins to help. The developer notices that the application already knows who the customer is before the first Claude API request goes out.

Prefetching fits this case. When the first tool calls of a task are predictable, the application runs those tools itself before the first model call and places the results in the first user turn. Here that means loading the account and the orders, then sending them along with the customer's opening message.

The model calls that existed only to request this data drop out of the loop. That matters because each call pays its own time to first token, the delay before output begins. The developer should measure both the typical wait and the slow tail after the change.